A broken formula in Google Sheets can be fixed, an unfamiliar one explained and a new one created by asking Claude in plain language. The same route produces charts, pivot tables, analyses, reports and dashboards, and it covers the formatting and styling of cells, ranges and whole sheets. These everyday tasks are performed by the spreadsheet agent of Autosheet, a plugin in the Claude marketplace.